**Roughly halving an agent's peak context**

An unmanaged research agent working through eight model-organism reviews reached 335,279 tokens of context. With three context-management features of the Claude API enabled, the same eight file reads peaked at 169,938 tokens, and the run finished in 13 turns holding just 13,749 tokens. Those features were tool-result clearing (removing old tool outputs), compaction (summarizing earlier turns) and the memory tool (saving notes outside the window). The figures come from a Claude Cookbook demo dated March 20, 2026. Its thresholds, 200,000 input tokens for clearing and 180,000 for compaction, were chosen to make the effects easy to see, so they should not be copied as production settings.